Some MCP servers may leave you with an access token and no means of refreshing it. That token can still be stored in a Claude Managed Agents (beta) vault, Anthropic's managed credential store, with one limit: the agent reaches the server only up to the moment of expiry and loses access afterward. To set this up, create the `mcp_oauth` credential with no `refresh` block at all.